When the company being researched is private, its funding history comes from Crunchbase or PitchBook, and biographies of its management come from LinkedIn. The company's own website and blog, along with press releases and media coverage, complete the list. These are the private-company sources set out for Task 1, Company Research, of the initiating-coverage skill, found in the equity-research vertical plugin of Anthropic's GitHub repository anthropics/financial-services.